Kwame is building an internal command-line tool for an energy company that can open a new private link to Claude, show existing ones, and fetch or replace the link's secret token.

The Tunnels API behind MCP Tunnels (private beta) covers each of these on `https://api.anthropic.com`:

- Create a tunnel: `POST /v1/tunnels` with the JSON body `{}`
- List tunnels: `GET /v1/tunnels`
- Reveal the tunnel token: `POST /v1/tunnels/{id}/reveal_token`
- Rotate the tunnel token: `POST /v1/tunnels/{id}/rotate_token`

Revealing the token uses POST, not GET. Creation looks like this, and all four calls need the same three required headers:

```shell
curl -X POST https://api.anthropic.com/v1/tunnels \
  -H "Authorization: Bearer $API_TOKEN" \
  -H "anthropic-version: 2023-06-01" \
  -H "anthropic-beta: mcp-tunnels-2026-02-24" \
  -H "Content-Type: application/json" \
  -d '{}'
```

Securing the tunnel token is the organization's responsibility.